**Questions and answers: how Lonely Planet and Ricoh USA were using Claude 2 in August 2023**

*Was Claude 2 the first Anthropic model on Amazon Bedrock?*
No. Claude 1.3 and Claude Instant were already there, among the first foundation models open to Amazon Web Services (AWS) customers when Bedrock launched in April 2023. Anthropic announced Claude 2's availability on the service on August 23, 2023.

*What was Lonely Planet doing with it?*
The travel information company's team was using Claude 2 on Amazon Bedrock to unlock decades of travel content and to help customers plan memorable trips.

*How did Lonely Planet explain the decision?*
Chris Whyde, its Senior Vice President of Engineering and Data Science, said: "We've turned to Claude 2 on Amazon Bedrock to integrate generative AI in a scalable, reliable, and secure way, making it easier than ever for our customers to access our world-class travel content when and how they want."

*What does Ricoh USA do, and where did Claude 2 fit?*
Ricoh USA provides workplace solutions and digital transformation services, which are designed to manage and optimize how information flows across businesses. As of August 2023, it was using Claude 2 on Amazon Bedrock to infuse generative AI into its operations.

*How did the two uses differ?*
Lonely Planet's use was aimed at travelers and the company's store of content, while Ricoh USA's was described in terms of the company's operations.